**Q: I built admin tooling for a Claude Console org, and a client on Claude Enterprise wants it too. What carries over unchanged?**

Both organization types use one Admin API under `https://api.anthropic.com/v1/organizations/`, so part of your tooling targets the same paths. Three areas are open to both Claude Console (Claude Platform) and Claude Enterprise (claude.ai): the member and invite endpoints, which are the same endpoints for either type; the IP allowlist endpoints, in beta for both; and the Usage and Cost Analytics API.

Credentials do not carry over, because the two types authenticate with different Admin API keys. Your client's user management calls need an Enterprise Admin API key with matching scopes. Each type also reaches a different subset of the API, so Console features such as workspaces, API keys and rate limits are unavailable to the Enterprise organization.